Two renames separate the oldest name of a Zoom Phone call webhook event from its newest one. The event `phone.call_log_deleted`, for example, becomes `phone.call_history_deleted` and afterwards `phone.call_element_deleted`. Every event listed follows this path from `call_log` through `call_history` to `call_element` in the webhook migration map that the Zoom plugin, a partner-built Claude plugin in anthropics/knowledge-work-plugins, keeps in its phone skill.